**Comparison: three ways that tools add up across groups in Claude Desktop 3P**

In the Enterprise Admin Console, each group can have one permission policy, and administrators rank policies by dragging them. For a user in several groups, managed MCP servers, plugin marketplaces, and plugin levels each combine differently.

| Item | Result for the user | Role of rank |
|---|---|---|
| Managed MCP servers | Every server that any policy selects | None |
| Plugin marketplaces | An ordered combination of lists, or one list | Central |
| Plugin levels | The first level in a fixed order | The level order decides |

**Managed MCP servers.** If a first policy turns Code off and selects the wiki server, and a second sets a token limit and selects the tickets server, a member of both groups has both servers, along with Code off and the limit.

**Plugin marketplaces.** Start from the highest-ranked policy that sets **Plugin marketplaces**. If **Also include the organization’s marketplaces** is selected there, the user gets its marketplaces, then those of each lower-ranked policy with the checkbox selected, then the organization-wide ones. A marketplace in several of these lists uses the settings from the first, even when the **Ref** differs. If the checkbox is cleared, only that policy's list applies.

**Plugin levels.** A policy's **Installation by plugin** tables set how single plugins install without copying their marketplace. They appear under **Plugin marketplaces** while the checkbox is selected, one per organization-wide marketplace that the policy doesn't list itself. You enter a plugin's name from `marketplace.json` and pick a level, and other plugins keep their organization-wide level. Conflicts resolve to the first of **Required**, **Added by default**, **Available**, **Not available**. Every device needs Claude Desktop 20.3155.0 or later first, since an earlier version adds no plugins from a marketplace with such a level.